While drawing an access map for a language-learning app, a developer puts an arrow from the lesson-grading agent's server to a single box labeled "grading workspace." Next to it, in the same Google Cloud project, sit a content-authoring workspace and a staging workspace with no arrows at all.

The map understates the server's access. The app uses self-hosted Managed Agents, in beta, on Claude Models on Google Cloud (Anthropic managed). Its worker, the process that picks up work and runs tools, authenticates with cloud credentials instead of the environment service key. The worker's IAM role applies across the whole Google Cloud project, to all of its workspaces.

An accurate map shows arrows to all three boxes. If any of these workloads is untrusted, workspace boundaries won't contain it, and the developer should give it a separate Google Cloud project.